While reviewing an acquired company's old supply agreement, a commercial counsel finds that it says nothing about transferring it to another party. His first instinct is to treat it as freely transferable and move on.

The integration-management skill in Anthropic's claude-for-legal corporate-legal plugin treats it differently. A contract with no assignment clause is classified `silent`, and its assignment defaults to the governing law. The skill therefore tells Claude to research what the governing law provides for assignment when a contract is silent, cite the controlling rule, and flag the contract for attorney review.

A `silent` contract goes in Tier 2. It does not land in Tier 4, the tracking-only group for contracts with no restriction or with explicit permission to assign to affiliates or successors.